# Worked example: demoting `ci-deploy-bot` to developer

An organization has a service account (a named non-human identity) called `ci-deploy-bot` with the org-level role `admin`. The team wants it to be a `developer` and also wants its outdated description gone. The Claude API's beta Update Service Account endpoint handles both in one request.

**Choosing the body.** The optional `organization_role` parameter replaces the role and takes `"admin"` or `"developer"`, so the team sends `"developer"` explicitly. Passing `null` or leaving the key out would keep the account an admin. For `description`, `null` behaves differently: it clears the field.

**Sending the request.**

```bash
SERVICE_ACCOUNT_ID=svac_01SDCCSbTxrXDpWc1phhtcfK

curl https://api.anthropic.com/v1/organizations/service_accounts/$SERVICE_ACCOUNT_ID \
    -H 'Content-Type: application/json' \
    -H 'anthropic-version: 2026-10-21' \
    -H "Authorization: Bearer $ANTHROPIC_API_KEY" \
    -d '{"organization_role": "developer", "description": null}'
```

The variable `ANTHROPIC_API_KEY` holds an OAuth access token with the `org:admin` scope, because an Admin API key is not accepted. Two Anthropic headers are optional on this endpoint: `anthropic-version`, a string that is set to `2026-10-21` above, and `anthropic-beta`, an array of AnthropicBeta values that is omitted above.

**Reading the result.** A 200 response carries a `BetaServiceAccount` object with `type` equal to `"service_account"`. The team confirms that `organization_role` reads `"developer"`, that `description` is an empty string, and that `id` and `name` match the intended account. The object's other fields are `created_at`, `created_by_actor_id`, `updated_at`, `updated_by_actor_id`, `archived_at` and `archived_by_actor_id`.